Outreach, in the words of its Claude marketplace listing, is "an end-to-end AI Revenue Platform for all go-to-market teams." That phrase is how the listing on claude.com introduces the product behind the Outreach plugin for Claude. It gives the category as an AI Revenue Platform, the scope as end-to-end, and the intended users as all go-to-market teams.